The developer of a warehouse inventory agent gave it tools for looking up stock levels. After letting the fast model consult a stronger one, he expects the stronger model to run those lookups too, and he wonders whether its full reasoning gets passed along.

On the Claude API, the advisor tool (beta, header `advisor-tool-2026-03-01`) works differently. The advisor model runs under its own system prompt, supplied by Anthropic, and it has neither tools nor context management. It sees his system prompt, tool definitions and earlier tool results as part of a quoted transcript, but it does not call those tools. Stock lookups remain the job of the executor, the faster model that carries out the task.

What flows back is also limited. The executor receives only the advice text in an `advisor_tool_result` block, and the advisor's thinking is not passed to it.